A marketing agency sets up a separate area of its Anthropic organization for each client campaign, and it shuts the area down when the campaign ends. With dozens of campaigns a year, an operations engineer wants the project tracker to trigger those steps.

These areas are workspaces, and Claude Platform's Admin API manages them at `/v1/organizations/workspaces`. The Python SDK accessor, available in releases from August 26, 2026 on, is `client.beta.organization.workspaces`. It has five methods: `create`, `retrieve`, `list`, `update` and `archive`. The tracker calls `create` at kickoff, `update` when details change and `archive` at the end of a campaign, while `retrieve` fetches one workspace and `list` returns them all.

The `ant` CLI covers four of these operations as `ant beta:organization:workspaces create|list|update|archive`. For example, an engineer reviews the current set with:

```bash
ant beta:organization:workspaces list
```